Whether a tenant administrator is working in the tenant view or the organization admin view of the Claude for Government admin portal, their questions come with tenant-wide context. Claude is told what their organizations are called and which settings the tenant has saved, and it is given other organizations' settings in the places where those depart from the tenant's. The panel that passes this along is Ask Claude.